**Why an MCP connection works over different communication methods**

One application connects its MCP client to an MCP server for GitHub through standard input/output, while another makes the connection over WebSockets. Both setups work, because the Model Context Protocol (MCP) standardizes the message types that client and server exchange, and those types let the pieces cooperate whatever mechanism delivers them. The term for this property is transport agnostic: client and server are not tied to a single way of communicating.